The Zoom plugin's Event Handling Pattern example for the Video SDK on React Native names four groups of events as priorities. First come session join/leave and error events. Status changes for users, video, audio and share form the second group. The third covers chat events together with command channel events, and the fourth covers recording and transcription status events. The plugin is partner-built and is published in Anthropic's knowledge-work-plugins GitHub repository.